# Five extraction sets compared: what diligence-issue-extraction checks

The diligence-issue-extraction skill, found in the corporate-legal plugin of Anthropic's claude-for-legal GitHub repository, reads virtual data room (VDR) documents and produces findings in house memo format, guided by house diligence categories and materiality thresholds. It is run as `/diligence-issue-extraction` followed by a VDR folder path or category name. Every document that Claude reads is checked against a standard set of concerns for its category.

| Category | Standard checks |
|---|---|
| Material contracts | Change of control; assignment restriction; exclusivity or non-compete; most favored nation (MFN); termination rights; unusual indemnities or liability exposure |
| Corporate | Cap table accuracy, outstanding options and warrants; board consent requirements for the transaction; stockholder agreement restrictions (drags, tags, ROFR); subsidiary structure and intercompany arrangements |
| IP | Ownership chain; open source in the product; key IP licensed versus owned; pending or threatened IP litigation |
| Employment | Change-of-control severance triggers; key employee retention risk; pending employment litigation; classification risk |
| Litigation | Pending matters and reserves; threatened claims; regulatory inquiries; pattern litigation such as consumer class actions |

Change of control appears twice, with different questions. For a contract, the skill asks whether this deal triggers the provision and whether consent is required. For employment, the concern is severance and its parachute cost.

Several other checks come with their own short questions. An assignment restriction raises whether the contract can move to the buyer, exclusivity raises whether the buyer's business is restricted, MFN points to pricing constraints, and termination rights raise whether the counterparty can walk because of the deal. In IP, the ownership chain turns on whether founder and employee assignments are in place, and open source is checked for copyleft risk. Classification risk means contractors who look like employees.